A biology graduate student started using Claude Code to tidy up analysis scripts. She suspects that she uses only a fraction of what it offers, and written lists of features do not stick with her; she learns by watching something happen and then trying it.

The `/powerup` command suits her. Claude Code 2.1.90 added it on April 1, 2026, and it offers interactive lessons that teach Claude Code features with animated demos. She starts it by typing the command in a session:

```
/powerup
```

If Claude Code does not recognize it, she can run `claude --version` in her terminal to see whether her installation predates 2.1.90, the version in which the lessons first appeared.